Every Monday, a supply planner at a bicycle manufacturer prepares parts data in several steps and then analyzes it. Her manager agrees that the routine should be automated, but asks two things first: will the team be able to see what the automation is doing, and can they control what it spends?

The manufacturer's data sits in Snowflake, where customers can build and deploy Cortex Agents. These are agents powered by Claude that automate multi-step data workflows, from preparation through to analysis, which is the span of her Monday routine. Snowflake's Claude Marketplace listing speaks to both of the manager's questions, stating that "Agents run on governed data with observability and spend controls." Observability addresses seeing what the agents do, and spend controls address the cost. The planner's team would build an agent for the workflow and deploy it.